**Worked example: enforcing SMART scopes in FastAPI**

The fhir-developer skill in Anthropic's experimental Claude for Healthcare plugin includes, in smart-auth.md, a Python/FastAPI example that checks a SMART on FHIR token's scopes. Its `parse_smart_scopes` function splits the scope string, matches each scope against `(patient|user|system)/(\w+|\*)\.([cruds]+|read|write|\*)`, and gathers permission letters per resource. It also has branches for legacy SMART v1 scopes, which are still widely used and end in `read`, `write` or `*`. Their v2 equivalents are `.rs`, `.cud` and `.cruds` respectively, so `patient/Patient.read` means the same as `patient/Patient.rs`.

The check itself:

```python
async def check_scope(request: Request, resource_type: str, action: str):
    """Verify the token has required scope for the action."""
    token_scopes = request.state.token_scopes
    permissions = parse_smart_scopes(token_scopes)

    action_map = {'create': 'c', 'read': 'r', 'update': 'u', 'delete': 'd', 'search': 's'}
    required = action_map.get(action, action)

    allowed = permissions.get(resource_type, set()) | permissions.get('*', set())

    if required not in allowed:
        raise HTTPException(status_code=403, detail=f"Insufficient scope. Required: {resource_type}.{required}")
```

Suppose a token carries `launch patient/Patient.write patient/*.rs`. The `launch` scope does not match the pattern. Patient receives c, u and d from the v1 `write`, and the wildcard `*` receives r and s. Updating a Patient passes, since the union holds u. Searching Observations passes through the wildcard. Deleting an Observation fails with a 403 whose detail reads `Insufficient scope. Required: Observation.d`.

That failure is the situation SMART's `403 insufficient_scope` error describes: a valid token without a required scope. Two other common errors have different causes. `401 invalid_token` signals an expired, malformed or revoked token, and `403 access_denied` signals a resource outside the patient compartment.